**Zero is not "reset to default"**

*In our other tooling, 0 means "use the default." I'm guessing that sending `"value": 0` to Claude's workspace rate limit endpoint does the same?*

No. In the `limits` array of `POST /v1/organizations/workspaces/{workspace_id}/rate_limits/{rate_limit_id}`, any integer that is zero or greater is stored as the workspace's own override for that limiter type, and that includes 0. The value that removes an override is `null` (`None` in the Python SDK). Once cleared, the workspace inherits the organization's value again:

```json
{ "limits": [{ "type": "requests_per_minute", "value": null }] }
```

The call needs Admin API credentials, the change takes effect within about an hour, and setting workspace limits isn't offered on Claude Platform on AWS.